**End-of-turn review in the Claude Code security-guidance plugin**

The end-of-turn review is a layer of the security-guidance plugin for Claude Code. A turn is one round in which you send a message and Claude works and replies. When the turn ends, the plugin computes a git diff of everything that changed in the working tree, whether through Claude's edit tools, Bash commands, or subagents, and sends it to a separate Claude review focused on security. It covers up to 30 changed files per turn and fires at most three times in a row before yielding to you. Outside a git repository it skips silently.